Unified Claude on Claude Desktop, the single message box that combines chat and Claude Cowork, decides what a message starts according to the device. If the device can run Cowork, the message starts a Cowork session, and that session follows the user's Cowork settings. On any other device, the message starts a chat instead.